**An event grants an agent no privilege**

An agent that receives a production incident event through MCP may decide to call a tool in response. That tool call is authorized in the ordinary MCP way, exactly as it would be without the event. Having received the event is never treated as authority for the action. The Model Context Protocol's Events extension specifies this as its action-time authorization rule, in the proposal numbered SEP-3415 and created on 2026-10-05.